`redirectPort` is an integer in the `inferenceIdpOidc` object of Claude Desktop on third-party (3P) (since version 2.7032.0) that fixes the loopback port for the sign-in redirect. When it is unset, the app uses a free port each time. Leave it unset for Entra ID, which accepts any loopback port. Set it for an identity provider that requires an exact port match, such as Okta, and register `http://127.0.0.1:<port>/callback` there, or `http://localhost:<port>/callback` if `redirectHost` is `localhost`.